# How to make Claude Tag quieter in a Slack group DM

Claude Tag replies to some top-level messages in a Slack group DM (a direct message among several people) even when nobody mentions it. You can turn that off for the whole group DM, or mute Claude in a single thread.

## Mention-only replies for the whole group DM

1. At the top level of the group DM, mention Claude and ask for the change.

   ```text
   @Claude only reply here when someone mentions you.
   ```

2. Claude posts a card in the thread under your message, with **Confirm** and **Cancel** buttons.
3. Select **Confirm** within 30 minutes. The person who confirms needs a connected Claude account in your organization and can't be a Slack guest.

The card turns into a line naming the person who confirmed and stating that Claude now replies only when @mentioned. The change applies to everyone in the group DM. Claude continues to answer mentions, and it continues to read replies in threads that started with an `@Claude` mention.

Claude can't make this change in two cases. One is when a guest is in the group DM and Claude runs there with channel-only access. The other is when an admin set **Channel member edits** to **Block** for the workspace or the organization.

## Switching back

Send a new request, then select **Confirm** on the new card that Claude posts.

```text
@Claude go back to replying here without a mention.
```

## Muting one thread

Open a thread that started with an `@Claude` mention and send this command, which works on one thread at a time:

```text
@Claude !mute
```